`rbac_group_managed_settings_not_found` is an error code of the Claude Code Managed Settings API, which is in beta and available to Claude Enterprise organizations only. It means that the RBAC Group has no Claude Code managed settings. The Delete RBAC Group Claude Code Managed Settings endpoint returns it with HTTP status `404` when the group in the path has no settings to delete, and the code appears in `error.details.error_code` of the response body.